A user who once selected "Always allow" for a connector in Claude for Outlook may find Claude asking again, with the button gone from the card. On a direct connection to Anthropic, this can be the work of the Claude organization's admins, whose removal of the button overrides the earlier choice. Their change can cover all connectors, just one, or a subset of one connector's tools. In that case the approval card reads "Your organization requires approval each time this tool is used."